# Worked example: tracing connections through Claude Code's sandbox lists

A developer puts this in `~/.claude/settings.json`, the user settings file for Claude Code:

```json
{
  "sandbox": {
    "network": {
      "allowedDomains": ["github.com", "*.npmjs.org", "api.example.com:443"]
    }
  }
}
```

The `allowedDomains` array pre-allows outbound destinations so that the sandbox doesn't prompt for them. Had it been left unset, which is the default, the permission mode would decide about every new host.

A sandboxed command connecting to `github.com` matches on any port. A connection to a subdomain of `npmjs.org` matches the wildcard. A connection to `api.example.com` matches on port 443 and on no other port.

Next, a command tries a host that none of the entries covers. Because `strictAllowlist` defaults to `false`, Claude Code allows, asks about, or refuses the host according to the permission mode, unless a setting such as `allowManagedDomainsOnly` refuses it first. The developer then adds this to the same file:

```json
{
  "sandbox": {
    "network": {
      "strictAllowlist": true
    }
  }
}
```

The unlisted host is now denied without a prompt. In-process tools such as `WebFetch` continue to follow their own permission rules.

Finally, suppose `api.example.com` is added to `sandbox.network.deniedDomains`, the block list for sandboxed outbound traffic. The connection on port 443 is blocked despite its `allowedDomains` match, since a denied domain stays blocked. The deny list is unset by default, can go in any settings file, and takes the same wildcard, port, and IPv6 syntax as the allow list.